**Q: I give the Claude Messages API several custom stop strings. How do I find out which one actually ended the response?**

Two response fields answer this together. `stop_reason` is `"stop_sequence"` when the model generated one of the strings in your request's `stop_sequences`. A separate response field, `stop_sequence` (singular), says which one. Its type is string or null, and it is a non-null string when one of your custom stop sequences was generated.

If `"END_OF_LIST"` were among your `stop_sequences` and the model produced it, the response would include:

```json
{"stop_reason": "stop_sequence", "stop_sequence": "END_OF_LIST"}
```

Note the naming: the plural `stop_sequences` goes in the request, and the singular `stop_sequence` comes back in the response.